**If my Claude break reminder goes off in the middle of something important, will it cut me off?**

It won't. A break reminder is an optional nudge tied to an amount of daily time with Claude that you choose yourself. When you reach that amount, Claude shows a reminder and you have three choices: stop, snooze it, or dismiss it and keep going. Because the reminder is not a hard lock, you can always finish what you were doing. To change the amount of time, go to Settings > Wellbeing (Settings > Time and focus in the older Settings layout). Break reminders are in beta on Free, Pro, Max, and Ultra plans.